A web developer for a local theater moved the rehearsal page's embedded video call from one display style to another. Ever since, actors are turned away with error `3004`, even though they insist they typed the right passcode.

In the Zoom Meeting SDK for Web, `3004` is WRONG_MEETING_PASSWORD, meaning the password is incorrect. The error-code reference in the Zoom plugin for Claude, found in Anthropic's knowledge-work-plugins repository, says to verify the password parameter, and its spelling depends on the view. Client View, which joins with `ZoomMtg.join`, uses `passWord` with a capital W. Component View, which joins with `client.join`, uses `password` in lowercase. He should confirm that his code uses the name for the view he switched to.

In Client View, the code can be caught in the error callback:

```javascript
ZoomMtg.join({
  // ... options
  error: (err) => {
    switch (err.errorCode) {
      case 3004:
        alert('Incorrect meeting password');
        break;
    }
  }
});
```